**Q: What does a basic Bash script for a Claude Code status line look like? I don't get how the model name and context percentage reach my script.**

Claude Code sends JSON session data on stdin. The script captures it with `input=$(cat)`, pulls out fields with `jq`, a command-line JSON parser you may need to install, and prints a line:

```bash
#!/bin/bash
input=$(cat)

MODEL=$(echo "$input" | jq -r '.model.display_name')
DIR=$(echo "$input" | jq -r '.workspace.current_dir')
PCT=$(echo "$input" | jq -r '.context_window.used_percentage // 0' | cut -d. -f1)

echo "[$MODEL] ${DIR##*/} | ${PCT}% context"
```

Two details matter. The `// 0` is a fallback for when the field is null, and `${DIR##*/}` keeps just the folder name instead of the full path. Whatever the `echo` prints is what Claude Code displays. Bash scripts like this one work on macOS and Linux.